# Decision Guide: Which Read Scope Returns This Zoom Data?

This guide starts from the data an app needs and names the classic OAuth scope, the permission Zoom associates with the matching API. It follows the Zoom plugin's scope reference in anthropics/knowledge-work-plugins.

**Is the data a registration report for a Zoom Events on-demand video (VOD) channel?** Choose `zoom_events_vod_reports:read` or `zoom_events_vod_reports:read:admin`. Each has exactly one associated API, Get VOD channel registration report.

**Does the data come from Zoom IQ?** Look at the scopes prefixed `iq_`, a group that includes `iq_account`, `iq_coaching`, `iq_comment` and `iq_conversation`, and continue with the questions below. Expect many APIs to be listed both in a current version and in one marked [Deprecated].

**Are indicators settings needed?** In the Zoom IQ group, Get indicators settings and its deprecated version are under `iq_account:read:admin`, whose description is "View all account settings information".

**Are scorecards needed?** Get conversation scorecards, current and deprecated, is a coaching API. The description of `iq_coaching:read` is "View your coaching information", while that of `iq_coaching:read:admin` is "View all coaching information".

**Is it the conversations themselves?** For List conversations, Get conversation information, Get conversation interactions or Get conversation content analysis, pick between `iq_conversation:read` ("View your conversations information") and `iq_conversation:read:admin` ("View all conversations information"). Each of those four APIs has a deprecated version listed as well.

**Is it scheduled meetings within Zoom IQ?** The same two `iq_conversation` read scopes list List scheduled meetings, the one API of their five that shows no deprecated version.